Short jobs are the norm for a school district's timetable-checking agent: it runs code against a schedule for a minute or two and stops. The developer, building on Claude Managed Agents, has been rounding every job up to a full hour and adding a second line for the container that runs the code.

Both habits overstate the bill. Session runtime, the time-based charge of Claude Managed Agents, costs $0.08 USD per session-hour and is measured to the millisecond, counting only time in which the session's status is `running`. Ninety seconds of running time costs $0.002 USD.

The container line should go. In Claude Managed Agents, session runtime replaces the container-hour billing model of code execution, so container hours are not billed on top. Tokens remain a separate charge at the model's rates.